Finding the 10 most common integration mistakes in an uploaded support ticket export, with the write-up kept where later threads can build on it, is one job Anthropic suggests. Launch preparation is another: a launch page, a support FAQ and an announcement email produced by Claude in three separate threads. Both are Anthropic's examples for redesigned Claude projects, the beta on Team and Enterprise plans in which one conversation is split into parallel threads.